An events agency invites a freelance photographer into a project's Slack channel as a guest for two weeks. Marguerite, who manages the agency's tools, asks whether Claude's part in that channel can differ while the visitor is there.

It can be set through `settings.guest_policy` on the `anthropic_beta_claude_tag_slack_channel` resource, which the Anthropic Terraform provider (public beta) uses for a Slack channel set up for Claude Tag. The attribute says what Claude does in a channel while a Slack guest is in it. Its nested options are `allow`, `channel_only` and `restrict`, each an attribute with no fields of its own.

Null clears the policy, and leaving it out of `settings` clears it too, after which it is inherited. Clearing a stored `restrict` can let Claude answer in the channel while a guest is present. The API can also refuse to clear `guest_policy`, in which case the apply fails and changes nothing.